Access to Claude Code, to Cowork, and to Claude on mobile, desktop and the web is what a team member gets from a seat on a usage-based Claude Enterprise plan. The tokens consumed aren't part of that: they're charged apart from the seat, at standard API rates, with per-model prices on the API pricing page. The charge that buys the access, and no usage at all, is the Enterprise seat fee.